# Case study: a venue-scouting agent outgrows its prototype

An events company built a prototype on Claude's Messages API that described pictures for its planners. To learn what a reply looks like, the team studied Anthropic's sample vision response, in which `claude-opus-5-6` answers "What is in the above image?" about a sunset illustration. The description arrives as Markdown inside one `text` block, with these fields beside it:

```json
{
  "stop_reason": "end_turn",
  "stop_sequence": null,
  "usage": {"input_tokens": 1030, "output_tokens": 350}
}
```

**First problem: prose where data was needed.** Markdown bullets read well on screen, but the planners' comparison sheet needed consistent fields. The team adopted structured outputs, the feature that returns guaranteed, schema-validated JSON from Claude.

**Second problem: information spread across websites.** Room capacities and floor plans sat on venue webpages. The browser use tool fit this job, since it lets Claude navigate pages, read them and interact with them. The tool works in a browser that the developer runs, so the team planned to operate that browser itself.

**Third problem: a booking program with no web version.** The company's reservations lived in desktop software. For that step the team picked the computer use tool, which controls desktop computer environments through the Messages API.

**Fourth problem: token use across many steps.** The sample's `usage` figures cover one request, and a scouting run now involved a long agentic loop. The team set a task budget with `output_config.task_budget`, which spans that full loop. The runbook records that this budget is advisory, so nobody treats it as a guaranteed limit.